**Test plan for a Messages API continuation function**

The function under test is Python code for the Anthropic SDK. It continues a web search turn on `claude-opus-5-6` after the API's server-side tool loop stops with `pause_turn`. It doesn't enable Resumable Messages (beta), where a resumption token is used instead, and it sends no container ID.

```python
TOOLS = [{"type": "web_search_20250305", "name": "web_search"}]

def continue_paused(client, user_message, response):
    return client.messages.create(
        model="claude-opus-5-6",
        max_tokens=4096,
        tools=TOOLS,
        messages=[user_message, {"role": "assistant", "content": response.content}],
    )
```

The caller invokes it only when `response.stop_reason == "pause_turn"`.

**Test 1: content is untouched.** Supply a paused response whose `content` includes a `server_tool_use` block with no result block. The outgoing `assistant` message must contain that block and everything else exactly as received.

**Test 2: nothing follows the assistant message.** The last entry in `messages` has the role `assistant`, and the earlier user message is still in front of it.

**Test 3: tools match.** The `tools` on the continuation equal those on the first request.

**Test 4: client tools take another route.** Supply a response in which Claude calls a tool that the application runs. The API reports that stop as `tool_use` and never as `pause_turn`, so `continue_paused` must not be called.

**Test 5: known gap.** Supply a paused response that includes a `container`, as one can when the code execution tool is in use. The continuation should send that container's ID back so that the turn's files are kept. The current function doesn't, so this test is expected to fail until container support is added.